**I need a person to approve each action before a tool runs, so I'm writing the loop by hand. Which pieces of the Claude API exchange am I dealing with?**

Two structures carry the exchange. When Claude calls one of your tools, you parse the `tool_use` block that represents the call. After your approval step and the tool's execution, you format a `tool_result` response. Errors are handled with `is_error`.

A manual loop is the right choice here: it suits human-in-the-loop approval, custom logging and conditional execution. For projects without those needs, the SDK tool runner, in beta on every model, takes over this work by running tools when Claude calls them and handling the request/response cycle.